**Worked example: a large migration in Claude Code**

Priya needs to move a repository of several hundred files from one logging library to another. She is using Claude Code with Opus 4.6.

Planning comes first, and she wants deep reasoning for it. Extended thinking is the step-by-step reasoning a model performs before responding, and she adjusts it through the effort level. That setting controls adaptive reasoning, which lets the model decide whether and how much to think on each step. Opus 4.6 qualifies, since effort is supported on Opus 4.6 and later, Sonnet 4.6 and later, Haiku 5.5, and Fable models. She picks higher effort and accepts more thinking tokens in exchange for deeper reasoning. A colleague suggests `MAX_THINKING_TOKENS`, which is a different control: it caps thinking tokens on models with a fixed thinking budget.

Midway through planning, a side question appears about which modules wrap the old logger. Priya uses a fork, a copy of the conversation so far that takes on separate work. She runs it as a subagent because she wants the answer returned to her conversation. Had she wanted to pursue the question on its own, the fork could have run as a separate session.

The migration itself is too wide for a single side task, so she turns to a dynamic workflow. This is a script that runs many subagents at once, meant for jobs such as large migrations and codebase-wide audits. Priya describes the task, Claude writes the script, and the script runs in the background while she keeps working.

For the short follow-up questions she asks afterward, she lowers the effort level, which is faster and cheaper.